Developers at a publishing startup complain that automated review comments too much on perfectly good changes. Their lead, Sofia, wants a number instead of anecdotes.

The Noise score from Claude Code's `/eval-builder` gives her one. It is the average number of comments `/code-review` makes when it reviews a healthy pull request, meaning a past pull request with no known bug. A result looks like this:

```text
Noise       4.1 comments per review of a healthy PR, 0.3 of them important
```

The count includes nits and pre-existing bugs that a review can hide. Comments that Sofia labels as real bugs don't count. To label them, she asks Claude to list the important comments on healthy pull requests.

`/eval-builder` is in public beta and needs Claude Code v2.1.346 or later and a Claude subscription.